Imagine briefing a coworker on a job: you would say what the task is, when it arises, and how to recognize a good outcome. Those three things, in that same everyday language, are what Claude should be told when it builds a plugin (a bundle of skills, commands, and connectors) on your behalf. This description is the first step of the conversation that opens after you choose **Create with Claude** in claude.ai or the Claude desktop app.